New to a team that builds a Windows video app for book clubs, Wei keeps mixing up how to turn on his own camera and how to display someone else's. He wants one rule that tells him where to look.

The singleton hierarchy guide in the Zoom plugin of Anthropic's knowledge-work-plugins repository sums up Zoom Video SDK navigation this way: "Start at `IZoomVideoSDK`, navigate to helpers for YOUR streams, navigate to users for THEIR streams." `IZoomVideoSDK` is the root object. Helpers such as the video helper control the local camera, not other people's. Other participants' video is reached through their user objects, by subscribing via their canvas or pipe:

```cpp
sdk->getVideoHelper()->startVideo();  // Starts YOUR camera

IZoomVideoSDKUser* remoteUser = ...;
remoteUser->GetVideoCanvas()->subscribeWithView(hwnd, ...);
```

The same summary adds a timing rule: subscribe to video in `onUserVideoStatusChanged`, not `onUserJoin`.